**Turning one test case into one Claude response**

Before anything can be graded, a test case from an evaluation dataset has to become an actual prompt and get an answer. In Python, an f-string places `test_case["task"]` below a fixed instruction, the course helper `add_user_message` puts the text in an empty message list, and the course helper `chat` returns Claude's reply. Claude Academy's "Claude with Amazon Bedrock" course wraps these steps in a function named `run_prompt`.

```python
def run_prompt(test_case):
    """Merges the prompt and test case input, then returns the result"""
    prompt = f"""
Please solve the following task:

{test_case["task"]}
"""

    messages = []
    add_user_message(messages, prompt)
    output = chat(messages)
    return output
```